To keep context light while inspecting a recorded user session, Claude can begin with a compact timeline of the session and fetch detail only afterwards. Having located the timestamp of the break, it retrieves the before/after screen diff, the screenshot and the DOM for that moment. This two-step method, summarized as "Map a session, then zoom to the moment," is one of the abilities that the Claude marketplace listing describes for the Fullstory connector.